**Life of a Zoom WebSocket connection, in sequence**

This timeline follows the Node.js example in Pattern 2 of the Zoom plugin guide "Retrieve Meeting Details and Subscribe to Events," from the anthropics/knowledge-work-plugins repository.

**Start.** The program calls `connectWebSocket`, whose first act is to obtain a Server-to-Server OAuth access token. It POSTs to `https://zoom.us/oauth/token` with Content-Type `application/x-www-form-urlencoded` and a body of `grant_type=account_credentials` plus `account_id`. The Authorization header is `Basic` with the base64 form of `client_id:client_secret`, and the result is read from `access_token`.

**Connection.** The function assembles `wss://ws.zoom.us/ws?subscriptionId=${subscriptionId}&access_token=${accessToken}`, placing both the subscription ID and the token in the query string. It then attaches four handlers:

```javascript
ws.on('open', () => {
  console.log('✅ WebSocket connection established');
});
ws.on('message', (data) => {
  const event = JSON.parse(data);
  handleWebSocketEvent(event);
});
ws.on('close', () => {
  setTimeout(connectWebSocket, 5000);
});
ws.on('error', (error) => {
  console.error('WebSocket error:', error);
});
```

**Tracking.** Separately, a `trackMeeting` function fetches a meeting's details and adds `String(meeting.id)` to a Set named `trackedMeetings`.

**Messages.** For each parsed event, `handleWebSocketEvent` reads `String(payload?.object?.id)` and returns at once unless the Set holds that ID. The guide marks this filter as critical. When `meeting.ended` arrives for a tracked meeting, its ID leaves the Set.

**Disconnection.** A closed socket triggers a wait of 5000 milliseconds, after which `connectWebSocket` runs from the top. Because the token request sits inside that function, each reconnection attempt fetches an access token again.